**Q: Two problems setting up the Claude Security action: the scan dies seconds after it starts, and in another setup we get TLS errors from our internal CA. Fixes?**

If a Claude Security GitHub Action scan fails within seconds of its start, check that your account serves the models. On Microsoft Foundry, this means confirming that the models are deployed in the resource named by the `foundry_resource` input, which is used together with `use_foundry`.

TLS errors from your own certificate authority are solved by installing its certificate on the runner. Using `sudo`, copy the authority's file to `/usr/local/share/ca-certificates/` as a `.crt` file, and then run `update-ca-certificates`.